A substitute covering a math class on short notice writes to Claude for Teachers, "I need a lesson for tomorrow." He has little time and wants to know how many questions will come back.

The math reference of the `k12-lesson-plan-creation` skill keeps the list short. When key information is missing, Claude is to ask in this priority order:

1. Grade level, if missing
2. Topic, if missing
3. Curriculum, if not inferable
4. State, if not inferable

Everything else is inferred. Three defaults are applied silently: a lesson of 45–60 minutes, universal access design, and CCSS as the standards framework. If a state is detected in the conversation, that state's framework overrides CCSS. The substitute's message gives neither grade nor topic, so those two come first, and lesson length is not among the questions.